Absolute paths and filesystem error text can turn up in the diagnostics of the hillclimb adapter, part of Claude Platform's eval report tooling. For that reason the diagnostics are never saved into `state.json` or `report.html`: `build-report` strips them ahead of writing either file. They exist in memory as part of what `load()` returns, and `build-report.mjs` prints them to stderr only under `--check`. The top-level fields concerned are `warnings` and `errors`, both `string[]`, and `trace_stats`, an `object[]`.